`Usage`, a field on message responses in the Claude Go SDK, contains the two values used to verify prompt cache hits on the Claude API: `CacheCreationInputTokens` and `CacheReadInputTokens`. After a request that sets a `CacheControl` marker (the prompt caching setting), both are read from the response, named `resp` here.

```go
fmt.Println("cache creation:", resp.Usage.CacheCreationInputTokens)
fmt.Println("cache read:", resp.Usage.CacheReadInputTokens)
```